The equity-research earnings command in Anthropic's anthropics/financial-services repository ends by delivering two outputs. The first is a DOCX report, an earnings update of 8-12 pages. The second is a summary that highlights the beat or miss on key metrics, any guidance changes, and the impact on the investment thesis, rated positive, negative or neutral.